Before asking his platform leads to study how Claude fits into planning, review, and release, Devraj needs three answers: how long the material takes, whether people earn a credential for their training records, and whether a colleague who dislikes lesson-by-lesson formats can just read it straight through.

For the Claude Academy course "The AI-native SDLC playbook", which covers integrating Claude across the software development lifecycle (SDLC), the answers are concrete. The course has 14 lessons and takes 1.5 hours. It offers no completion badge, so Devraj should not promise one to his team. The colleague who prefers one continuous document can read the full playbook as a single page on the Claude blog instead of working through the lessons on Claude Academy.